# Worked example: serving a version that scanned as `warn`

An administrator at a Claude Enterprise organization manages an organization-owned Plugin named `code-review-helper`, with the ID `plugin_01JyHfbRkZvD1gW7oTqXc3Ne`. Members are served `pluginver_01K9wPcHd4Rm2Tx8Vq6Ln3Sb`. A later version, `pluginver_01KaZmQpRsTuVwXyZ2b4c6d8`, was stored without being served, and the administrator wants to release it with the Update Plugin endpoint of the Plugins API.

The organization has content scanning enabled, so the scan result matters. The later version shows:

```json
{
  "assessment": "warn",
  "reason": "credential_exposure",
  "status": "completed"
}
```

A `warn` assessment is accepted. Had the assessment been `fail` or `unknown`, or the status `errored`, the endpoint would refuse the version with HTTP 400 and `error_code` `scan_failed`.

Using an Admin API key with the `write:plugins` scope, the administrator runs:

```bash
PLUGIN_ID=plugin_01JyHfbRkZvD1gW7oTqXc3Ne
curl https://api.anthropic.com/v1/organizations/plugins/$PLUGIN_ID \
    -H 'Content-Type: application/json' \
    -H 'anthropic-version: 2026-10-21' \
    -H "Authorization: Bearer $ANTHROPIC_API_KEY" \
    -d '{"served_version_id": "pluginver_01KaZmQpRsTuVwXyZ2b4c6d8"}'
```

Because the ID names a later stored version, that version starts being served and is pinned, which cannot currently be undone. No additional version is created. Passing `pluginver_01K9wPcHd4Rm2Tx8Vq6Ln3Sb` afterward would roll the Plugin back.

The reply is HTTP 200 and a `BetaPlugin` object with `"type": "plugin"`. The administrator reads `served_version_id`, `served_version_pinned` and `latest_version_id` for the version state. The same object carries `content_scan`, the Plugin's `components` (such as a skill named `review-pr`), its `owner` and its `marketplace_id`.